**Trimming an EFS project plan**

*I inherited an Enterprise Frontier Safeguards task list with two lines: "run eligibility check" and "apply eligibility mark." We're using one user profile for the whole application. Do those tickets stay?*

Remove both, provided that you qualify for that path. The Enterprise Frontier Safeguards (EFS) path with one user profile for the whole application includes neither the eligibility check nor the eligibility mark.

Confirm three things before closing the tickets. You're on Claude Platform, you hold the key and bucket, and your answer to the question about your end users is No. The profile is then used only with that key and bucket. Skipping those two steps doesn't remove approval: the profile still has to be approved for your whole application.